One Python script can hold a whole multistep workflow in programmatic tool calling, the Claude API feature where Claude calls your tools from a code execution container (`code_execution_20260120` or later). Claude may write calls that run one after another or inside a loop, add conditional logic that depends on intermediate results, and wrap the calls in preprocessing and post-processing. Claude is not sampled between those calls, which saves tokens and latency. A loop with a condition might look like this:

```python
found = []
for sql in ["<sql>", "<sql>"]:
    rows = json.loads(await query_database({"sql": sql}))
    if rows:
        found.append(rows)
```